**Self-test: required or not? Claude Platform user profiles in six cases**

A user profile identifies one end customer, a person or company using Claude through your product, on the Claude API requests you make for them. Decide each case before reading the answer.

**1. Your staff use Claude to draft internal release notes.**
Not needed. Requests for your organization's own usage take no user profile.

**2. You run a router that forwards outside developers' prompts to Claude. Are profiles aimed at you?**
Yes. They are for anyone offering Claude in a product or service to people outside their company, and that covers routers, gateways, and resellers.

**3. An end customer gets zero data retention (ZDR) from you on one of the certain models covered by the rule.**
Required. On certain models you also need ZDR terms before you offer ZDR in promptable offerings.

**4. You offer a model with standard data retention only. Do you need ZDR terms?**
No, whichever model it is. Whether profiles are required then depends on cases 5 and 6.

**5. An end customer uses the Cyber Verification Program through your platform.**
Required, as with other Anthropic programs used through your platform. The program approval is the customer's, not your platform's.

**6. An end customer fits neither case 3 nor case 5.**
Required if Anthropic has told you that your platform must use user profiles. If Anthropic hasn't said so, or you aren't sure about some part of your product, ask your account team; without one, ask Anthropic support (https://support.claude.com/en/articles/9015913-how-to-get-support).